Omar administers developer tools for a logistics firm. Engineers report `429` responses in Claude Code: some clear up without anyone acting, while others, from the company's gateway, stop the work at once.

Two different things share that status code. A temporary throttle is transient, so Claude Code retries it automatically. A gateway's spend-limit `429` is not a throttle, so Claude Code does not retry it; that case falls under the "Spend limit reached" error.

Sign-in type and version also matter. For someone signed in with a claude.ai subscription, Claude Code retries 429 throttles even when they lack the plan's quota headers. Before v2.1.199, such throttles were retried for API key and Enterprise sign-ins only. Omar should check that subscription users run v2.1.199 or later, and treat spend-limit responses as a budget matter that retrying will not clear.